Owen, a solo developer making a personal-finance helper, wrote a lookup tool that finds other tools for Claude. Its description field still says "helper", and he is unsure what belongs there.

He can borrow the wording from the Claude Cookbook recipe "Tool search with embeddings" (November 24, 2025), a Python example that uses `claude-sonnet-5-5`. Its `tool_search` meta-tool, the tool through which all other tools are discovered, carries a description that tells Claude when to call it:

```python
"name": "tool_search",
"description": "Search for available tools that can help with a task. Returns tool definitions for matching tools. Use this when you need a tool but don't have it available yet.",
```

The three sentences cover what the tool does, what it returns, and the trigger: a needed tool is not available yet. In the recipe, `tool_search` is the only tool Claude receives initially.